# Worked example: triaging one app review in Python

A mobile team receives the review "Love the new editor, but sync keeps failing." The goal is a result that a program can branch on, such as which queue gets the review and which labels it carries. On Claude Platform this job belongs to structured outputs, a stable feature that returns the classification as JSON matching a schema, so application code can act on the categories.

With the Anthropic Python SDK, the whole task fits in one script:

```python
from pydantic import BaseModel

client = Anthropic()


class Classification(BaseModel):
    category: str
    confidence: float
    tags: list[str]
    sentiment: str


feedback_text = "Love the new editor, but sync keeps failing."
response = client.messages.parse(
    model="claude-opus-5-6",
    max_tokens=1024,
    output_format=Classification,
    messages=[{"role": "user", "content": f"Classify this feedback: {feedback_text}"}],
)

print(response.parsed_output)
```

**The shape.** `Classification` is a Pydantic model, a class that inherits from `BaseModel` and declares typed fields. Its four fields describe what Claude returns: a category as a string, a confidence score as a float, tags as a list of strings, and a sentiment as a string.

**The request.** The method is `client.messages.parse()`. It names `claude-opus-5-6` as the model, sets `max_tokens` to 1024, and puts the review inside a user message that begins "Classify this feedback:". The class `Classification` itself is the value of `output_format`.

**The result.** Once the call returns, the parsed classification is available at `response.parsed_output`. The script prints it. A triage service would use the category to pick a queue and the tags to label the ticket.